Team names load correctly in an animation studio's desk-assignment app, yet the rosters underneath them never fill in. The developer's Compliance Access Key was created with a single scope, `read:compliance_org_data`.

In Claude's Compliance API, the group endpoints for a Claude Enterprise organization are split across two scopes, which are the permissions attached to a key. `read:compliance_org_data` covers List Compliance Groups and Get Compliance Group, so the names arrive. List Compliance Group Members, the call that returns the people in one group, requires `read:compliance_user_data`.

The fix is a Compliance Access Key (`sk-ant-api01-...`) created with both `read:compliance_org_data` and `read:compliance_user_data`, which lets the app go from the group list to every roster. Substituting an Admin API key (`sk-ant-admin01-...`) does not help, because calls authenticated with one return 403 Forbidden.